**What are the exact event names for bans and restrictions on Claude API user profiles, and can I start building against them?**

Organization webhooks (beta on the Claude API) define two event types for enforcement actions, meaning restrictions or bans on a user profile:

- `user_profile.enforcement_action_opened` is triggered when Anthropic opens an enforcement action on a profile.
- `user_profile.enforcement_action_resolved` is triggered when an action ends, either because Anthropic resolves it or because its `expires_at` time passes.

You can start building, with one large caveat: delivery of both events isn't live, and Anthropic doesn't send them. Registering an endpoint for them is allowed, and you can write your handler from the documented event format, but no event will reach that endpoint while delivery is off.